`signature` is the field that a Claude thinking block must carry, complete, when it goes back to the Claude API. Two 400 errors guard it:

```text
messages.{i}.content.{j}.thinking.signature: Field required
messages.{i}.content.{j}: Invalid `signature` in `thinking` block
```

The first means the block was rebuilt without a signature. The second means the signature was cut short, changed or sent empty. A thinking block can't be written by hand, so return the one from the response.